**Why Claude Tag reports missing Slack permissions**

A workspace may have approved the Claude Slack app before a permission that Claude now needs was added to it. That gap causes the majority of Claude Tag's Slack app permission errors. Closing it takes a Slack workspace admin, who approves the app again so that it receives today's full set of permissions. Settings already configured stay in place, and the permissions are the only thing that changes. The place to do this is the Claude for Slack page (claude.com/claude-for-slack).